**`programs.efs` for customers who apply directly**

`programs.efs` (`Programs.Efs` in C# and Go), the Enterprise Frontier Safeguards (EFS) status on a Claude Platform user profile, can be empty for a customer who applies to Anthropic directly until Anthropic approves them. Such a customer has no eligibility mark. One troubleshooting step applies: retrieve the individual user profile without any beta whose name starts with `user-profiles-`. If the status is still empty, ask the customer where their application stands.